**Tinyphone Pro is a monthly subscription, correct?**

No. The Tinyphone plugin listing in the Claude marketplace describes Tinyphone Pro as a single payment. Tinyphone, which keeps only the apps you choose on a kid's or a parent's iPhone, is free for one phone. Two things require Tinyphone Pro: managing more than one phone, and using your own modes. A parent managing a single child's iPhone without modes of their own can stay on the free option, while someone managing a second phone needs the one-time Pro payment.